Severity in Claude Security is assigned per finding and has four levels: Critical, High, Medium, and Low. The rating depends on how exploitable the issue is in your codebase, not on the category of vulnerability itself, and Claude uses the project's threat model to assess it. As a result, one category can land at different severities in different repos. Claude Security is in beta for users on Enterprise plans.